`mount_path` on `sessions.resources.add` in Claude Managed Agents is the absolute path inside the session's container where a file appears. Its default is `/mnt/session/uploads/<file_id>`. The assistant-ui × Claude Managed Agents quickstart (`managed-agents/assistant-ui` in anthropics/claude-quickstarts) goes one level deeper: its composer, the box where the user types and attaches files, mounts each attachment here:

```
/mnt/session/uploads/<file_id>/<name>
```

The file id segment stops repeat uploads of the same filename from colliding, and the basename at the end keeps the path readable.